Twenty Claude models can stream tool input to the client without server-side buffering. The Haiku models are `claude-haiku-4-5-20251001` and `claude-haiku-5-5`. From Sonnet come `claude-sonnet-4-6`, `claude-sonnet-5`, `claude-sonnet-5-5` and `claude-sonnet-5-6`. Opus contributes `claude-opus-4-5-20251101`, `claude-opus-4-6`, `claude-opus-4-7`, `claude-opus-4-8`, `claude-opus-5`, `claude-opus-5-5` and `claude-opus-5-6`. The remainder are `claude-mythos-preview`, `claude-mythos-5`, `claude-mythos-5-1`, `claude-mythos-5-2`, `claude-fable-5`, `claude-fable-5-1` and `claude-fable-5-2`. Together they make up the supported model list for fine-grained tool streaming on the Claude API.